**Q: I'm drafting an on-call runbook with one row per refusal category value. Is there guidance for filling in the "what to do" column, or is that all up to us?**

Guidance exists. The Claude API classifies a refusal with a refusal category, and Anthropic's reference page "Refusal categories" goes through its values one at a time. For every value it states how a developer should handle it, which fills your action column. It also states which models return that value, and that is worth a column too: check each row against the Claude models that your service calls. A third column can hold what the value covers, since the page defines that as well.